`cma-with-egress` is required for starting the worker in one situation: you run self-hosted Claude Managed Agents with a sandbox image that you built yourself, and the egress gateway is in use. That gateway is `cma-egress`, a proxy included in the release archive that stands between your sandboxes and the internet. It stays off unless you enable it. When you do enable it, make your custom image launch the worker through `cma-with-egress`.